Designers at a furniture maker copy drawings by hand between their laptops and the company's document server, even though Claude Desktop is already connected to that server. Their administrator wants Claude to move the files.

Two managed keys cover this. `mcpFileUploadsEnabled` allows file uploads to managed MCP servers, and `mcpFileDownloadsEnabled` allows file downloads from them. Managed MCP servers are the ones that the organization configures for its users. Both keys are booleans, added in Claude Desktop v19.28495.1 (2026-12-15, also covering 19.28495.0).

MDM deployments use those key names in a plist or the registry. The JSON for a local file or bootstrap remote configuration uses shorter names:

```json
{
  "mcp": {
    "fileUploadsEnabled": true,
    "fileDownloadsEnabled": true
  }
}
```

Because each direction has its own key, he can allow one without the other.